Mechanics using a troubleshooting app for commercial refrigeration units type in fault codes and then wait on a blank screen. The app's developer has covered the gap with rotating canned messages such as "Checking the compressor," which have nothing to do with the actual question.

The Claude API offers real content for that moment. Thinking is the work Claude does before it answers, and an application can stream thinking summaries: it shows the summary as it arrives and then shows the answer. Anthropic's "Streaming thinking summaries" example demonstrates the pattern.

The text is a summary that a different model writes from the full thinking, and no `display` value returns the raw thinking. Setting `display` to `"omitted"` sends no thinking text ahead of a streamed answer, and billing covers the full thinking either way. With adaptive thinking, Claude decides per request whether to think, so some replies have no summary.